**Q: What one field is worth logging on fallback credit retries?**

Log `usage.fallback_credit.status.reason`. In fallback credit, the Claude Platform beta (`fallback-credit-2026-07-01`) that discounts cached tokens when a refused request is retried on another model, this response field tells you the cause when the credit token fails.

The log matters most for best-effort retries. When the token fails on one of those, the request still succeeds and is simply billed at the normal price, so a successful response doesn't prove that you got the discount. You also can't recover the money afterward: once a retry has been served at the normal price, the credit is never applied to it. Recording the reason lets you fix the cause before more retries pay full price.